A product manager keeps asking engineers whether it is a good day to ship. With Anthropic's On-Call Kit, the default in `ONCALL.md` is no standing status service. When she asks for status, the answer comes from open incident records plus health signals the team chose, such as merge-queue depth, deploy lag on critical branches or error rates.

If she wants a standing report, the team can opt in to the `weather` skill, a skill being a markdown instruction file for one job. It is routine 6 in `templates/routines.md` and produces an event-gated report with four mood tiers: sunny, partly_cloudy, overcast and stormy. The team sets the tier boundaries in the setup Interview, using signals like deploy freshness and trunk health. The skill reads those boundaries and never invents them (CLAUDE.md rule 15).